Zoom is an animation concept in slack-gif-creator, Anthropic's skill for making animated GIFs for Slack, and it works by changing scale and position. Zooming in takes the scale from 0.1 to 2.0 and crops the center of the result. Zooming out takes the scale from 2.0 down to 1.0. Motion blur is an optional extra for drama, and it is added with a filter from PIL, the Python imaging library.